A procurement assistant fetches spec sheets from vendor sites, and Claude also has a shell for crunching numbers. Fetched files currently land in the shell's working folder, and a script pastes their text straight into the chat.

For the browser toolset, in beta in the Anthropic Python and TypeScript SDKs, downloads should be handled more tightly, because pages can try to trigger actions with real effects. The developer creates the download directory personally, with mode `0700`, and mounts it `noexec,nosuid,nodev`. That directory is the one named by `download_dir` in Python's `BetaLocalFilePolicy` or `downloadDir` in TypeScript's `BetaNodeFilePolicy`, for example `/task/downloads`.

It must stay out of reach of other tools that Claude can call, such as a shell or a file tool, so it cannot be the shell's working folder. The pasting script should go too: a downloaded file is not read into the conversation, or run, until a person decides to.